**I have several Anthropic profiles on my machine. Which one counts as active?**

*I'm new to the `ant` CLI and honestly can't tell how it or the SDK decides which of my config files to use.*

A profile is a named configuration file read by the Anthropic SDK and the `ant` CLI. The active name comes from the first of three places:

1. The `ANTHROPIC_PROFILE` environment variable.
2. The contents of `<config_dir>/active_config`, a one-line file in your configuration directory.
3. The literal name `default`.

Two commands write `active_config`. Running `ant profile activate <name>` does so, and `ant auth login` does too, in two cases: when it names a profile, or when the file doesn't exist yet.

```bash
ant profile activate production
```

After this, `production` is active unless `ANTHROPIC_PROFILE` names something else.